"Whatever you think is best" does not settle a design question when Claude is building a Cowork plugin under Anthropic's guidance: Claude should offer specific recommendations and have the user confirm them explicitly. The aim is that no ambiguity remains once files start being written. Questions are therefore targeted, grouped by component type, and answered before work continues. These rules make up Phase 3, Design & Clarifying Questions, of the create-cowork-plugin skill in the knowledge-work-plugins repository.